An aquarium-care service maps a host folder into every single-use agent container so that tank notes survive, and a cron job sweeps up whatever is left behind.

Both pieces can go. With a per-session container on self-hosted Claude Managed Agents (beta), built around the SDK's `EnvironmentWorker`, tank notes belong in a memory store, which Anthropic holds. The image needs a writable `/mnt/memory`, where the worker creates each store's directory. Those directories don't have to be bind-mounted to the host: the worker uploads changes before the sandbox exits, and a discarded sandbox leaves nothing to clean up.

How the container is stopped matters. On an early stop, the upload runs only when the container receives a signal that the entrypoint turns into cancellation, such as SIGTERM wired to cancel the Python task running `handle_item()`. A kill skips teardown, and unsynced edits are lost.